`medium` is the recommended effort level for Claude Sonnet 4.6, but it is not the default. Effort controls how many tokens Claude spends, and this model uses `high` when none is given, so set the level explicitly to avoid unexpected latency. `medium` offers the best balance of speed, cost and performance for most applications, including agentic coding, tool-heavy workflows and code generation. In Python with the Messages API:

```python
import anthropic

client = anthropic.Anthropic()

response = client.messages.create(
    model="claude-sonnet-4-6",
    max_tokens=4096,
    messages=[{"role": "user", "content": "Generate a SQL query that lists duplicate emails"}],
    output_config={"effort": "medium"},
)
```